**`client.beta()` in the Claude Java and Rust SDKs**

`client.beta()` is a method call, parentheses included, that gives the Claude Java and Rust SDKs their namespace for requests with beta (experimental) features. The languages differ in how beta names are attached. Java calls `.addBeta()` once per name and chains the calls:

```java
.addBeta("feature1").addBeta("feature2")
```

Rust has `.add_beta()` for adding a name and `.betas()` for listing several:

```rust
.betas(["feature1", "feature2"])
```

Either SDK then sends the `anthropic-beta` header on the developer's behalf.